Tomás writes the help center for a scheduling tool. The company has a Claude connector in the Anthropic directory with broad, safe defaults, plus a separate URL that enterprise customers add as a custom connector for elevated permissions. His setup article only mentions the directory, and enterprise admins keep asking support where the extra access is.

A developer who offers both paths should document both in their own product docs. For the listing, Tomás links its permanent URL. For the enterprise path, he can share an install link that prefills the **Add custom connector** dialog, which the user still reviews and confirms:

```text
https://claude.ai/directory/connectors/SLUG
https://claude.ai/customize/connectors?modal=add-custom-connector&connectorName=NAME&connectorUrl=ENCODED_URL
```

The `connectorUrl` value is percent-encoded, and organization Owners can use the same parameters on `https://claude.ai/admin-settings/connectors`. He also notes that Claude can mark the custom connector's open MCP Apps **Unverified**.